The Lusha Talent Sourcing plugin for Claude includes a connector, the component that links the plugin to an outside service. This connector has the same name as the plugin, Lusha Talent Sourcing, and it connects to mcp-hr.lusha.com. On the plugin's page in the Claude marketplace, it appears first under the heading "What's included", ahead of the plugin's three skills.